**Q: We run one C# service and one Go service. How does each set up a client for Claude in Amazon Bedrock on `bedrock-mantle`?**

In C#, construct `AnthropicBedrockMantleClient` from `Anthropic.Bedrock` and send requests with `client.Messages.Create`:

```csharp
using Anthropic.Bedrock;
using Anthropic.Models.Messages;

var client = new AnthropicBedrockMantleClient(new() { AwsRegion = "us-east-1" });

var message = await client.Messages.Create(new()
{
    Model = "anthropic.claude-opus-5-5",
    MaxTokens = 1024,
    Messages = [new UserMessageParam { Content = "Hello, Claude" }],
});
```

Go uses `bedrock.NewMantleClient` from `github.com/anthropics/anthropic-sdk-go/v2/bedrock`. It returns a client and an error, so check the error before calling `client.Messages.New`:

```go
client, err := bedrock.NewMantleClient(
	context.Background(),
	bedrock.MantleClientConfig{AWSRegion: "us-east-1"},
)
if err != nil {
	panic(err)
}

message, err := client.Messages.New(context.Background(), anthropic.MessageNewParams{
	Model:     "anthropic.claude-opus-5-5",
	MaxTokens: 1024,
	Messages: []anthropic.MessageParam{
		anthropic.NewUserMessage(anthropic.NewTextBlock("Hello, Claude")),
	},
})
```

The region field is `AwsRegion` in C# and `AWSRegion` in Go.